**An unfamiliar `svac_...` account in our usage**

*There's a service account ID starting with `svac_` in our usage report. Nobody here made it, it's missing from our service account list, and the Admin API doesn't return it. We do run Claude Managed Agents. What is it?*

That description fits the Anthropic-managed service account for Managed Agents (beta). Anthropic creates one in each workspace where sessions run, and usage from sessions started with a workspace key or by a deployment is reported under it.

Both absences are expected. This account isn't listed alongside the service accounts that you create yourself, and the Admin API's service account endpoints leave it out. If sessions run in several workspaces, each of those workspaces has its own such account.